# Worked example: reading a Plugin object

A successful call to Create Plugin (`POST /v1/organizations/plugins`) answers with HTTP 200 and a `BetaPlugin` object. The endpoint is part of Anthropic's Plugins API for Claude Enterprise organizations; Claude Platform organizations and those with HIPAA readiness enabled do not have it. Part of a sample response follows.

```json
{
  "id": "plugin_01JyHfbRkZvD1gW7oTqXc3Ne",
  "components": [
    {"description": "description", "name": "review-pr", "type": "skill"}
  ],
  "content_scan": {
    "assessment": "warn",
    "reason": "credential_exposure",
    "status": "completed"
  },
  "created_by": {
    "email_address": "user@example.com",
    "type": "user_actor",
    "user_id": "user_01WxYzAbCdEfGhJkMnPqRsTu"
  },
  "latest_version_id": "pluginver_01KaZmQpRsTuVwXyZ2b4c6d8",
  "marketplace_id": "marketplace_01HxQ3v9KpZ2mTn8RwLc4Ys7",
  "reach": "contained",
  "served_version_id": "pluginver_01K9wPcHd4Rm2Tx8Vq6Ln3Sb",
  "served_version_pinned": true
}
```

**Which identifier is which?** Here the Plugin's ID has the prefix `plugin_`, the two version IDs have `pluginver_`, and the marketplace ID has `marketplace_`.

**What do members receive?** They receive the version in `served_version_id`, which is the one claude.ai serves. It differs from `latest_version_id` in this object, which means the newest version is not being served. The same difference appears when a version saved in claude.ai is still waiting for its content scan.

**Has it been pinned?** Yes. A true `served_version_pinned` means that the served version was pinned through Update Plugin or in claude.ai. With a false value, storing a new version would normally make it the served one.

**What does the served version hold?** It holds one component, a skill called `review-pr`. Its content scan has completed with a `warn` assessment for `credential_exposure`.

**How far does it reach?** The value is `contained`. The alternatives are `privileged`, `remote`, or `null` for an unclassified version.

**Who created the Plugin?** A `user_actor` did, identified by email address and user ID.